**Notion already has its own agent, so what does Claude add on top of it?**

Notion Product Manager Eric Liu drew the line this way: "Our agent is good at using Notion, but it's not the best at coding, and Claude is very good at that." He added that a whole world of files exists beyond Notion pages and that "Claude is really good at generating that long tail of artifacts." The work also runs in parallel in Notion's Claude Managed Agents workflow. Liu described kicking off 30 prototype tasks at once, leaving, and coming back to find all of them completed.